**The "Edit Config" button in Claude Desktop**

"Edit Config" opens the configuration file that Claude Desktop uses for local Model Context Protocol (MCP) servers, and it creates the file if none exists yet. The button is in the "Developer" tab, in the left sidebar of the Settings window. To open that window, click the Claude menu in the system's menu bar and select "Settings...". These are not the settings inside the Claude window itself. On macOS, the Claude menu appears in the top menu bar.